While porting a travel-itinerary planner from the Claude API to the Amazon Bedrock InvokeModel API, a developer reaches the code that lowers Claude's workload after the itinerary is drafted. The old code switched that ability on with a header, and she needs to know where the value belongs now.

The ability is per-message effort, a beta that sets a new effort level mid-conversation through a `system` message. On Amazon Bedrock (`bedrock-runtime`), which covers InvokeModel, the beta value travels in the request body's `anthropic_beta` array rather than in a header:

```json
"anthropic_beta": ["mid-conversation-output-config-2026-07-01"]
```

The entry she appends to `messages` has empty `content` and the new level:

```json
{"role": "system", "content": [], "output_config": {"effort": "low"}}
```

Her model must be one that `bedrock-runtime` supports for this beta: Claude Fable 5.2, Claude Mythos 5.2, Claude Fable 5.1, Claude Opus 5.6, Claude Opus 5.5 or Claude Sonnet 5.6.